**No Zoho Books connection. What do I export for the close?**

Three things. When no Zoho Books entry works, the month-end-prep skill in Anthropic's small-business plugin tells Claude to ask the owner for the **Profit and Loss** report, the **Account Transactions** report, and the **bank statement**. The Account Transactions report should cover all accounts for the month being closed. This request belongs to the skill's fallback path, which applies only when no Zoho Books connection works. Even with the connector live, Claude still asks for the Profit and Loss export and the bank statement, because the connector exposes neither reports nor bank transactions.